A receiver, in self-hosted Claude Managed Agents, is an MCP server or gateway that checks agent identity tokens. Your server signs a short-lived JSON Web Token (JWT) naming the agent and sends it with that agent's MCP calls. The receiver verifies the token against public keys that you publish and can then grant each agent its own access. Set the receiver up to accept an agent's tokens before that agent begins sending them, or its calls can fail.